**`memory_20250818` compared with a hand-built store**

The `memory_20250818` tool in the Claude API lets the model decide what to save and when, as part of its tool-use loop. A hand-built memory, like this Python store written after one session and injected into the next session's first prompt, puts those decisions on the developer:

```python
class SimpleMemoryStore:
    def __init__(self):
        self._store: dict[str, str] = {}

    def save(self, key: str, value: str) -> None:
        self._store[key] = value

    def load(self, key: str) -> str | None:
        return self._store.get(key)

    def keys(self) -> list[str]:
        return list(self._store)
```

The tool is preferable because the model is better positioned for that work: mid-reasoning, it knows which facts matter and when it needs to recall them.